**Do subagents get their own separate traces in Claude Code? I figured I'd need to stitch them together myself.**

No stitching is needed. With Claude Code's beta tracing, a subagent spawned by the Agent tool, or by the legacy Task tool, stays inside the same trace. The subagent's `claude_code.llm_request` spans (its API calls) and `claude_code.tool` spans (its tool calls) nest under the `claude_code.tool.execution` span of the tool call that spawned it. That execution span is a child of `claude_code.tool`, which sits under the turn's `claude_code.interaction` span.

Code Mode follows a similar pattern: calls made from code nest under the `claude_code.tool.execution` span of the `REPL` tool.